Nadia, an operations lead at a catering business, has asked Claude to size the corporate lunch market. The job involves research and formatting, so it takes a while. She sits watching the screen, afraid of missing a question, while a supplier comparison that she also wanted help with goes untouched.

Claude Cowork does not require her to wait. Cowork handles the full research and formatting loop, and while that task runs she can open a new session from the sidebar for other work. She starts the supplier comparison there. The signal to watch for is a grey dot in the sidebar, which appears when the running task needs attention. When Nadia sees the dot, she returns to the market sizing session, deals with what it needs, and goes back to her second session.